A site reliability engineer who has just inherited a company's Slack setup is looking at one channel's Claude configuration. She can see the values, but she cannot tell where each was set: on the channel itself or somewhere broader.

The `anthropic_beta_claude_tag_slack_channel` resource answers this with its `sources` attribute. The resource belongs to the public beta Anthropic Terraform provider and represents a Slack channel set up for Claude Tag. For each setting, `sources` reports the settings level, such as the channel or its workspace, that the value comes from. It covers all six settings: `enabled`, `environment_id`, `guest_policy`, `instructions`, `model` and `reply_mode`.

Five of them report a single level. `sources.instructions` is a list, since several levels can contribute text. The whole attribute is read-only, so she consults it to trace a value and makes any change to the channel in `settings`.